Whether a structure travels in the `params` of a Model Context Protocol (MCP) RPC method or comes back as its `result`, it should have its own name and its own top-level schema, with the method definition merely referencing it. The rule covers all such structures, in both directions. It is the central principle of SEP-1319, the MCP proposal from 2025-08-08 that decoupled payloads from RPC method definitions and reached Final status.